**Claude Platform on AWS and the `compaction` parameter**

Claude Platform on AWS accepts the `compaction` parameter on its Messages API as a beta feature, on-demand compaction, which returns a summary of the conversation in place of a reply.

| Family | Supported versions |
| --- | --- |
| Claude Opus | 5.6, 5.5, 5, 4.8, 4.7, 4.6 |
| Claude Sonnet | 5.6, 5.5, 5, 4.6 |
| Claude Haiku | 5.5 |
| Claude Fable | 5.2, 5.1, 5 |

No Claude Mythos model is on the platform's list.